**Incremental output from a one-line shell command**

Watching a reply from Claude Opus 5.6 arrive incrementally takes a single terminal command with the `ant` CLI:

```bash
ant messages create --stream --model claude-opus-5-6 --max-tokens 1024 --message '{role: user, content: "Hello"}'
```

Three of the options are the same ones a non-streaming Claude Messages API request uses: `--model`, `--max-tokens` and `--message`. The one option responsible for the streamed delivery is the `--stream` flag on `ant messages create`.